A podcast hosting company's developer adds her organization's own encryption key to Claude Enterprise at 9 a.m. and posts in the team channel that everything from now on is covered. She plans to bulk-upload episode transcripts to a project before lunch.

Her announcement is premature. A customer-managed encryption key (CMEK) on Claude Enterprise takes effect up to a day after it is added, so the morning's uploads may arrive before the key applies. Data written before the key takes effect counts as existing data and is encrypted with Anthropic's key. Content added on the day the key is added might also be missing from search until it's next updated.

If she wants the transcripts under the company's key, she should let a full day pass after adding it and upload them then.